A Ruby program that called the Claude API successfully earlier and now gets 401 errors may be using a CLI sign-in token that has aged out. Compare the current time with the `expires` value printed by `ant auth status`. If it has passed, the cause is a known limit of the `anthropic` gem through at least 2.22.0: it picks up an `ant auth login` sign-in yet does no renewal of its own.